**Agent deleted a memory file and it came back**

*Claude Managed Agents beta, self-hosted sandbox, store attached as `read_write`. The agent removed a file, and after a sync it was there again with newer content. Bug?*

That matches normal conflict handling. If the memory changed in the store since the previous sync, and the file was deleted in the sandbox during that same window, the two changes conflict, because a deletion counts as a change.

The worker, your process that keeps sandbox files and the memory store in sync, settles this case at the next sync by writing the store's version back to the sandbox. The agent's deletion is lost. Its tool call still succeeded and it receives no notice, so check the worker's log for a warning about the loss.